Subtitle translation for a film archive runs as batch pods on Google Kubernetes Engine (GKE) with Workload Identity. The pods already reach the Claude API using their Google identity, and the lead engineer now asks how tightly to limit who gets in.

With Workload Identity Federation (WIF), a federation rule's `match` block defines which Google identity tokens Anthropic exchanges for access tokens, and it should be locked to the narrowest scope that fits. Four settings do that:

- `claims.sub` holds the service account's full numeric unique ID. Never use `subject_prefix` for Google tokens, because a trailing `*` matches accounts across every Google Cloud project.
- `claims.email` pins the readable service account address.
- `audience` equals the value requested from the metadata server, such as `https://api.anthropic.com`.
- On GKE, for `format=full` tokens, a `condition` such as `claims.google.compute_engine.project_id == "my-project"` limits the rule to one project's nodes.